**I'm an org owner and Claude says "This design system can't be the default yet." What do I do, and can we have two defaults?**

That message means the design system hasn't been shared with everyone. As an owner, set its audience to Anyone at [your organization] in Share first. Then make it the default in either of two places: turn on Default design system in Share, or choose Set as default next to it in Settings > Design systems. Two defaults aren't possible. Each organization has one, and setting a new default replaces the old one. Only an organization owner can set it. Design systems in Claude are in beta on Pro, Max, Ultra, Team and Enterprise plans.